**"Yes (qualified)": what is stored and what isn't**

"Yes (qualified)" is the rating between "Yes" and "No" in the Claude API feature eligibility tables, which cover Legacy ZDR (legacy zero data retention), Enterprise Frontier Safeguards ZDR (EFS ZDR, in beta) and HIPAA readiness. A feature with this rating doesn't store your prompts or Claude's outputs. It does retain one thing: a bounded technical artifact, kept briefly because the feature needs it to function. To learn what that artifact is for a given feature, read the Details column in the feature's row.